Before approving a new add-on for his five-person web agency, Dmitri wants a full inventory of the actions it gives an AI assistant. He is looking at a shared team memory and asks how many operations it exposes and what they are called.

The KoalaFix connector in the Claude marketplace has ten tools: `docs_read`, `docs_search`, `open`, `recall`, `remember`, `save`, `settle`, `share`, `verify` and `work`. For team knowledge, `recall` asks what the team knows, `remember` records a decision, rule or fact, and `verify` confirms or updates a fact. For coordination, `work` tracks tasks, `open` lists waiting items and `settle` retires, dismisses, undoes, resolves or erases. For personal notes, `save` keeps a private note and `share` copies one to the team. The remaining two, `docs_search` and `docs_read`, search and read KoalaFix's own help pages.